A publishing house plans to launch an internal manuscript-tagging tool on Claude Platform on AWS, and the project plan allows two days for "getting approved by Anthropic" for its safeguards program. The developer who owns that line item needs to know where to apply and how long it takes.

Approval for Enterprise Frontier Safeguards (EFS, in beta) starts in the Verification Portal, Anthropic's site for applying to programs. This route serves three platforms: Claude Platform, Claude Platform on AWS, and Claude Models on Google Cloud (Anthropic managed).

Two conditions shape the plan. The program is meant for established organizations that Anthropic can verify from public records, so the publisher must be verifiable that way. Review can also take several weeks, which makes a two-day slot unrealistic. The developer should submit the portal application well ahead of launch.